**Restricting a Claude Tag network rule by URL path**

A Bundle Domain, which is a network rule of a Claude Tag Bundle, can be narrowed to particular paths with regular expressions in RE2 syntax. Since a pattern may match at any position in the path, an expression meant for the start needs an anchor, as `^/docs(/|$)` has. Sending null instead of a list makes the rule apply to all paths. In the Claude API's beta Update Bundle Domain request, these expressions belong in `match.path_patterns`.